**The `runtimeClass.name` setting of the `cma-sandboxes` chart**

`runtimeClass.name` tells the `cma-sandboxes` Helm chart which RuntimeClass to use for self-hosted Claude Managed Agents sandboxes on a Kubernetes cluster that is neither GKE nor EKS. The RuntimeClass can be one for gVisor or for another sandboxed runtime. Such a cluster needs two more things: the upstream Agent Sandbox controller and a CNI (network plugin) that enforces NetworkPolicy.